**Effort level and program toolkits**

The effort level is a setting in Claude's model menu. Choosing a higher effort level helps Claude develop more sophisticated program frameworks when it is asked for a program design toolkit, a multi-sheet Excel planning workbook. The benefit comes from work done before building starts: Claude plans the structure, considers implementation challenges, and tests the logic connections.